Google Cloud offers Claude models in a Google-managed version and an Anthropic-managed version, and a developer might expect each to have its own ID for Claude Opus 4.7. They share one. The same string also selects the model on Claude Platform on AWS, on Microsoft Foundry, and on the Claude API, while the two Amazon Bedrock platforms use prefixed IDs instead. The shared ID has no prefix:

```text
claude-opus-4-7
```